**If I add Paxton Legal Research to Claude, can I have it search our matter files and upload the memo I draft?**

No on both counts. The Paxton Legal Research connector for Claude is read-only. What it searches is legal sources, meaning U.S. statutes, regulations, rules, case law, and indexed EEOC and NLRB decisions. Your private matter files are outside its search. The connector also cannot edit documents or upload them, so it won't change an existing file or send your memo anywhere. Use it to find and read authorities, retrieve their full text, and inspect case citation relationships.